**Q: What is Jotform App Builder on the Claude marketplace?**

Jotform App Builder is a connector listed in the Claude marketplace at claude.com/marketplace/plugins/jotform-apps. Its purpose is building and managing no-code apps with AI, meaning apps made without writing code, and the work happens directly in Claude. The listing sums it up this way: "Build and manage no-code apps with AI. Create CRM apps, event apps, school apps, and internal tools. Customize layouts, automate workflows, and publish and share apps." The marketplace page has an "Add to Claude" link for the connector. It covers both new apps and changes to apps that already exist.